**From a confirmed email to the contract text**

Once the user has confirmed which Gmail message contains the contract, Claude still has to reach the document itself. The contract-review skill in Anthropic's Small Business plugin sets the order: retrieve the whole thread first, then find the attachment and read it. For the retrieval, the skill's reference file `gmail-fetch.md` names the Gmail MCP connector's `get_thread` tool.